Sending prompts to `claude-opus-5-6` through Microsoft's chat abstraction, with function invocation enabled, needs `using Microsoft.Extensions.AI;` and one builder chain on a client from the Anthropic C# SDK:

```csharp
using Anthropic;
using Microsoft.Extensions.AI;

AnthropicClient client = new();
IChatClient chatClient = client.AsIChatClient("claude-opus-5-6").AsBuilder().UseFunctionInvocation().Build();

ChatOptions options = new();
var response = await chatClient.GetResponseAsync("Hello, Claude", options);
```

The last line passes a prompt and a `ChatOptions` object to `GetResponseAsync`. `UseFunctionInvocation` is the builder step for function invocation, and the method that exposes the `AnthropicClient` as an `IChatClient` is `AsIChatClient`.